**Q: As I understand it, when the Private Equity plugin for Claude finds targets, it also looks at whether we already know them. Correct?**

Correct. The `deal-sourcing` skill in the Private Equity plugin, listed in the Claude marketplace, runs a private equity (PE) deal sourcing workflow with three parts. It discovers target companies, checks the CRM (the firm's customer relationship management system) for existing relationships, and drafts personalized founder outreach emails. The CRM check is the step you have in mind. The listing recommends the skill for sourcing new deals and prospecting companies, and its sample sourcing prompt reads: "Source acquisition targets in the healthcare IT space with $20-50M revenue."